Scheduling in report-builder, a skill in Anthropic's Small Business plugin, is a property of the skill itself, and no separate command is needed. If the owner asked for a cadence, such as weekly or monthly, the skill tells Claude to confirm it in one line. Its example confirmation reads: "Saved. I'll run this the first Monday of each month."